What kinds of resources can I attach to a session's sandbox when using Claude Managed Agents on Amazon Bedrock?

The beta API accepts four kinds. A resource for a session's sandbox is described by `BetaManagedAgentsBedrockSessionResourceParams`, which is a union, so each resource you pass takes one of these shapes:

- `BetaManagedAgentsMemoryStoreResourceParam`
- `BetaManagedAgentsS3MountResourceParams`
- `BetaManagedAgentsS3ObjectResourceParams`
- `BetaManagedAgentsSandboxPathResourceParams`

Going by their names, these cover a memory store, an S3 mount, an S3 object and a sandbox path. One condition applies to three of the four: with any type but `memory_store`, the session's agent needs the `read` tool enabled, or the create-session request fails with a 400 error.